# Worked example: moving a team onto Claude apps gateway

Priya administers Claude Code for a team whose developers have claude.ai subscriptions. The company wants their usage to land on its own provider account.

**Picking the software.** She chooses Claude apps gateway, Anthropic's self-hosted proxy between Claude Code and a model provider, which is included in the `claude` binary. For the upstream she could use Amazon Bedrock, Claude Platform on AWS, Google Cloud, Microsoft Foundry or the Anthropic API. She selects Microsoft Foundry.

**Working out the bill.** Developers will connect with a gateway credential. Under that condition, their usage is charged to the organization's provider account at API rates. Their claude.ai subscriptions play no part and incur no charge for it.

**A failed first sign-in.** Office laptops have `HTTPS_PROXY` set. Claude Code routes its requests through that proxy, even those addressed to the gateway. When the proxy applies to a Claude apps gateway that you host, sign-in needs the proxy's hostname to resolve to private addresses, or else needs the gateway host in `NO_PROXY`. The company's proxy hostname does not resolve to private addresses, so Priya takes the second route:

```bash
export NO_PROXY="claude-gateway.example.com"
```

**Checking analytics.** Signing in to a Claude apps gateway causes Claude Code to disable its Anthropic-bound client analytics for the session. That leaves the startup analytics that come before sign-in. Priya prefers to have those off as well, so she delivers `DISABLE_TELEMETRY` in the client-side managed settings on each laptop.